**Q: I added a site to my allowed websites so that Claude Science could use my saved API key there, but the key still isn't used. Shouldn't allowing the site help?**

The fix goes the other way. When Claude doesn't use a saved API key in Claude Science (beta), remove the site from your allowed websites. In **Settings > Capabilities**, also check that **Allow plugin-listed web requests** is on.

Who can make these changes depends on the plan. On Team and Enterprise plans, an Owner controls both the toggle and the allowed websites, so you need to ask an Owner. It's also worth retrying in a new chat that isn't shared, isn't connected to your own compute, and isn't in the new version of projects (beta).